The tres-report-create skill of the TRES Finance plugin for Claude Code sets two rules for newly added reports. Claude uses the `exportType` returned by `availableReportTypes` verbatim as `exportFormat`, and it declares variable types from what `introspect` reports rather than from memory. The skill says the second rule alone prevents the 400 "used in position expecting type X" failures. The usual types are:

```
outputFormat → ReportOutputFormat
currency     → String
timestamp_*  → DateTime
list filters → [String]
```